The GoDaddy plugin is a listing in the Claude marketplace on claude.com. Its description names four things a user can do from chat: find domains, explore products, set up email, and manage a GoDaddy store. In the listing's own words: "Find domains, explore products, set up email, and manage your GoDaddy store — all from chat." The page offers an "Add to Claude" link.